**Q: How do I calculate a systematic sample? Numbers, please.**

The audit-support skill in Anthropic's finance plugin gives three steps for systematic selection in SOX control testing:

1. Calculate the sampling interval as population size / sample size.
2. Select a random starting point within the first interval.
3. Select every Nth item from that starting point, where N is the interval.

The skill's illustrative example uses a population of 1,000 items and a sample of 25. Dividing 1,000 by 25 gives an interval of 40. With a random start at item 17, which falls inside the first 40 items, the tester selects items 17, 57, 97, 137 and so on through the population.